**Q: Writing cleanup code for several languages. What releases a half-read Claude message thread stream in Go, Java, PHP, Ruby, and C#?**

A stream that you don't read to its end has to be ended so that the thread can take its next turn. The step depends on the SDK:

| SDK | How to end the stream early |
| --- | --- |
| Go | Call `Close` |
| Java | Call `close()` |
| PHP | Call `close()` |
| Ruby | Call `close()` |
| C# | Dispose of the enumerator |

C# often needs no extra line, because leaving an `await foreach` loop disposes of the enumerator. The reason for all this is that the message thread helper (message threads are in beta, header `message-threads-2026-08-12`) records a response when the stream gets to `message_stop`.